**Skill or plugin for our company-wide coding conventions in Claude Code? I can't tell them apart.**

They work at different levels. A skill is reference material that Claude loads only when it is relevant to the current task. A plugin is a versioned bundle that can hold skills, hooks, and commands together. A platform team owns the plugin centrally and can install it for everyone through managed settings.

Both help you move conventions out of CLAUDE.md files that are always loaded. If your aim is simply to have guidance appear on demand, write a skill. If you also want central ownership, versioning, and installation for every developer, bundle the skills into a plugin.